**Reading Claude Code's LLM request traces: I assume the input token count already has cached prompt tokens in it. Right?**

Right. Claude Code 2.1.331 added three things to `claude_code.llm_request` trace spans: `gen_ai.usage.*`, `gen_ai.response.model` and `gen_ai.operation.name`. Among the usage attributes, `gen_ai.usage.input_tokens` includes prompt cache tokens. If a dashboard of yours adds cache tokens on top of that value, it would count them twice, so treat `gen_ai.usage.input_tokens` as already containing them when you build totals from those spans.